**`/resume` in the agent view**

`/resume`, when typed in Claude Code's agent view, opens a picker of past sessions. This behavior began in version 2.1.212. The picker includes sessions that were deleted from the agent view's list, so removal from the list does not hide them here. The session the user picks is resumed as a background session.